**Q: I'm curious how a security vendor splits things up on Claude Managed Agents for Amazon Bedrock. Did KnowBe4 have to write its own orchestration?**

A: KnowBe4 said it did not. In Anthropic's public preview announcement, the company, an early access customer, explained that Amazon Bedrock operates the agent loop while its agents' tools stay in its own AWS account, all under the IAM, VPC and audit controls it already uses. It added: "In early testing, we saw measurable improvements to our software factory without building the orchestration ourselves." KnowBe4 framed its requirements this way: "Security is what KnowBe4 sells, so our agents have to meet the same bar."